**Claude remembered my company's old name. Can I see what it has saved about me and fix it?**

Yes. Everything Claude remembers is stored as a list of short files, found under Topics in Memory settings. You can open each file to read it, edit it, or delete it. A company's former name is in fact the example Anthropic used in its August 25, 2026 memory announcement: change the name in the one file that holds it, and every conversation from that point forward uses the corrected version. You make the fix once and do not need to repeat it in each new chat.